"It's all AWS, so it's all one string," reasons a developer moving a beekeeping advice bot, and he pastes `anthropic.claude-opus-5-5` into the settings for Claude Platform on AWS. That ID belongs to a different platform.

The model ID for Claude Opus 5.5 carries a prefix only on the two Amazon Bedrock options:

| Platform | Model ID |
| :-- | :-- |
| Amazon Bedrock | `anthropic.claude-opus-5-5` |
| Amazon Bedrock (bedrock-runtime) | `global.anthropic.claude-opus-5-5` |
| Claude Platform on AWS | `claude-opus-5-5` |

Claude Platform on AWS takes the plain form, just like the Claude API, Microsoft Foundry, and both Claude Models on Google Cloud offerings (Google managed and Anthropic managed). The fix for the beekeeping bot is to delete the prefix and send `claude-opus-5-5`.